To learn what a clean result actually examined, a reader turns to the Coverage section of a Claude Security plugin report, which lists what was omitted and the reason. The listing comes from a rule for whole-repository scans in Claude Code: no top-level directory may go unaccounted for. Each is scanned or else set aside explicitly, for instance as documentation, generated code or vendored code, and a check of this accounting happens ahead of the search.